An administrator can't assume that cloud features are off once the unified HIPAA configuration has been applied to a Claude Enterprise organization. The configuration can disable Claude Code cloud sessions, cloud scheduled tasks, and Remote Control, yet a feature that was enabled and available to members beforehand can remain enabled. Whatever policy forbids should be switched off, so all three settings are reviewed on two pages. **Organization settings > Capabilities > Automation** holds the **Scheduled tasks** toggle, while **Organization settings > Claude Code** holds the toggles named **Cloud sessions** and **Remote Control**.